**Q: Is Claude Sonnet 4.6 still the latest Sonnet? And what kind of thinking should I turn on for it?**

It is no longer the latest. Claude Sonnet 4.6 is a previous-generation Sonnet, and the current one is Claude Sonnet 5.6 (`claude-sonnet-5-6`).

If you stay on Claude Sonnet 4.6, use adaptive thinking. The model supports it, and it is the recommended thinking mode there. Adaptive is the thinking type named `adaptive` in the request's `thinking` field:

```json
"thinking": {"type": "adaptive"}
```

Claude Sonnet 4.6 gives you a 1M-token context window and up to 128K output tokens to work with. Claude Sonnet 5.6 has those same two limits, so window size alone is not what separates the versions.